A cloud administrator gets a ticket from an engineer whose Claude Code session shows `Google Cloud credentials expired or invalid`. She is about to paste her standard checklist: redo the application default sign-in, verify the service account key file, refresh the gateway token. Before sending it, she looks at the engineer's environment and finds `CLAUDE_CODE_USE_ANTHROPIC_GOOGLE_CLOUD` set.

That variable changes which instructions apply. When it is set, the troubleshooting steps for Claude Models on Google Cloud (Anthropic managed) apply instead of the credential steps for Google Cloud's Agent Platform, so she sends the engineer to those.

The same redirection holds for the related Claude Code message `Google Cloud authentication failed`. One case overrides it: if the hint says credentials are managed by this environment, the launching app owns the credential, and the engineer retries or contacts the administrator.